**Answering an empty `POST` at a Claude Tag gateway's address**

When you connect a gateway, the service you run between Claude Tag and your internal systems, the console runs its connection check against the bare address, without any path. Your gateway must respond to an empty `POST` there by verifying the token, returning 2xx for an accepted subject and 401 or 403 for a rejected one, and taking no other action. Ordinary agent traffic normally goes to a path, though an agent hitting the bare address gets an identical verdict. Anthropic's sample gateway names this root route its readiness route.